Some evenings the reminder that Adaeze's tutoring app posts in Zoom chat never appears, and her log says nothing about the reason. She needs the Windows app to tell her what went wrong.

In the Zoom Meeting SDK, the chat controller's `SendChatMsgTo(msgInfo)` returns an `SDKError` code. The Windows chat example in the partner-built Zoom plugin, in Anthropic's knowledge-work-plugins repository, switches on it. `SDKERR_SUCCESS` means the message was sent, `SDKERR_INVALID_PARAMETER` means invalid message parameters, `SDKERR_NO_PERMISSION` means no permission to send chat, and `SDKERR_WRONG_USAGE` means chat is not available, possibly because the app is not in a meeting. A default case prints any other code.

```cpp
SDKError err = g_chatController->SendChatMsgTo(msgInfo);
switch (err) {
    case SDKERR_SUCCESS:
        std::cout << "Message sent" << std::endl;
        break;
    case SDKERR_INVALID_PARAMETER:
        std::cerr << "Invalid message parameters" << std::endl;
        break;
    case SDKERR_NO_PERMISSION:
        std::cerr << "No permission to send chat" << std::endl;
        break;
    case SDKERR_WRONG_USAGE:
        std::cerr << "Chat not available (not in meeting?)" << std::endl;
        break;
    default:
        std::cerr << "Failed to send: " << err << std::endl;
}
```